**Two teams here both say they're "on Google Cloud," yet they report different supported models for offering EFS to customers. Who's wrong?**

Probably neither. Claude Models on Google Cloud comes as an Anthropic managed offering and a Google managed offering, and Enterprise Frontier Safeguards (EFS) for customer traffic covers different models on each. The Anthropic managed one shares the Claude API's list of 16 models, spanning Fable, Opus, Sonnet and Haiku. The Google managed one has three: Claude Fable 5.2, Claude Fable 5.1 and Claude Fable 5. Ask each team who manages its deployment, and the mismatch should explain itself. On both offerings the feature is in beta and runs on the Messages API.